**My backend keeps a "current page" pointer, so it would be simplest to ignore `tab_id` and always act on that page. Acceptable for a Claude browser toolset driver?**

No. Every member of your driver that takes a `tab_id` must act on the tab that the ID names, whichever page your pointer happens to be on.

A second tab rule governs the state report that you return from `_browser_state` (`browserState` in TypeScript): whenever any tab is open, exactly one of them must be active. With three tabs open, for example, a report marking two as active or none as active breaks that rule. Both requirements apply to subclasses of `BetaAbstractBrowserToolset20260801`, which is in beta in the Anthropic Python and TypeScript SDKs.